**11,065 words, 7 skills, 6 scripts**

Roughly 11,065 words are spread over 7 core SKILL.md files, the main document of each skill. Reference docs add some 10,000+ words of detailed guides. Six scripts handle validation, testing and parsing, and the working examples number 12 or more, spanning settings files, plugin layouts, MCP (Model Context Protocol) configs and hook scripts. These figures are the ones that the README of Anthropic's plugin-dev plugin, the Plugin Development Toolkit for Claude Code, gives as its total content.